**Q: We run Claude on Amazon Bedrock. What's the AWS-side way to block a particular Claude model, including one people have already started using?**

The control depends on whether the model is in use yet.

- **Blocking from the start:** deny `bedrock:InvokeModel` with an IAM policy or a service control policy.
- **A model already in use:** deny all Bedrock actions on that model's ARN, the AWS identifier for the model resource.

Both controls apply at the provider, outside the app. That makes them different from the model lists in Claude Desktop on 3P (Claude Desktop on a cloud provider) and the Claude Code CLI, which only set what users can pick in those apps.